**Q: I found a skill called listener-creator in one of Anthropic's demo repos. What does it build, and can I use it in my company's mail service?**

It builds event-driven email listeners, which are TypeScript files that monitor email events and run custom logic when their conditions are met. The skill is at `email-agent/agent/.claude/skills/listener-creator/SKILL.md` in Anthropic's claude-agent-sdk-demos GitHub repository and is part of the Email Agent Demo, a demonstration email client powered by Claude.

A company mail service is outside its intended use. Anthropic intends the Email Agent Demo for local development only and says it should not be deployed to production or used at scale. The demo stores email credentials in plain text environment variables and has no authentication or multi-user support.